# Local or Remote? Deciding Where an MCP Server Should Run

A Model Context Protocol (MCP) server launched on your laptop or workstation, typically over the stdio transport, is an ordinary child process of your user account. It can read what you can read and open outbound connections. Work through these questions before accepting that exposure.

**Does the server need something from this machine?** Reading your working tree, driving a local tool, and reaching hardware all justify a local process. Wrapping a remote API does not. A server that only calls an internet service gains nothing by running on your laptop, and you still take on every risk of local execution.

**If it needs nothing local, is a remote version offered?** Use it and skip the local install. A server reached over Streamable HTTP executes no code on your machine, relies on the protocol's authorization flow where a local server would have a token sitting in a config file, and is patched in one place. Risk remains: the protocol threat model (OAuth flows, token handling, confused deputy attacks) applies to it in place of the local-machine one.

**Does it need nothing local, yet ship only as a stdio process?** For a third-party server, ask why. The author may simply have taken the easiest route, but this is also exactly how a malicious or overcollecting server reaches a machine. An overcollecting server is a legitimate one that gathers more than its job requires.

**Does the capability exist only as a local process?** Some do, and those exceptions are worth keeping. All local precautions then apply in full. When you are unsure about provenance, install the server only if you can read its source code and identify its publisher, and pin the exact version.